`ant beta:environments list` is the `ant` CLI command for finding an environment's ID on a self-hosted Claude Managed Agents server. The Docker Compose stack calls its environment `compose-sandbox`, so a `--transform` expression that matches this name returns the ID:

```bash
ENVIRONMENT_ID=$(ant beta:environments list --format raw \
  --transform 'data.#(name=="compose-sandbox").id' --raw-output)
```

The variable is then ready for the `--environment-id` flag of `ant beta:sessions create`. Run the lookup in a terminal where `ANTHROPIC_BASE_URL` and `ANTHROPIC_API_KEY` point at your server, because without them `ant` calls the hosted service.